`client.open_telemetry` is an attribute of the client in the `anthropic` Python SDK that shows the client's OpenTelemetry tracing settings. What it reports is the merged result of two inputs: the arguments passed to the constructor and the `ANTHROPIC_OPEN_TELEMETRY*` environment variables. The value includes `propagation` and a `traces` group with `enabled`, `content_mode` and `max_content_bytes`. OpenTelemetry tracing in the SDK is in beta.

```python
import anthropic

client = anthropic.Anthropic()
print(client.open_telemetry)
```